The **Code** tab in the Claude app for iOS and Android is where your Claude Code sessions are reached. Tap **Code** in the app's navigation to get to them. When the tabs show only icons and no labels, Code is the square with `< >` inside it. A second route exists for new work: opening claude.ai/code/new on your phone starts a new Code session in the app.